In a recipe assistant built on the Claude API, every prompt begins with today's date and the contents of the user's pantry, followed by several pages of cooking guidelines that never change. The developer enabled prompt caching but the first words of each reply arrive no sooner.

The order is the problem. Prompt caching reuses a prefix, the opening stretch of the prompt, and here that opening differs from one request to the next. The fix is to put static content first and whatever varies after it. For this app, the cooking guidelines move to the top, and the date and pantry list follow them.

Reordering changes the prompt the model reads, so it is more than a speed tweak. The developer should run the reordered version on an eval, a set of test tasks with scored results, to check that the recipe suggestions hold their quality.